**Q: Where can `enabledPlugins` be set in Claude Code, and which place wins?**

`enabledPlugins` declares which plugins should be on, and Claude Code accepts entries from six sources. From lowest precedence to highest:

1. `--add-dir`: settings files in a directory passed with that flag, for this session only
2. `user`: `~/.claude/settings.json`, for you in every project
3. `project`: `.claude/settings.json`, for everyone who clones the repository
4. `local`: `.claude/settings.local.json`, for you in this repository only
5. `flag`: the `--settings` value passed at launch, for this session only
6. `managed`: managed settings, for every user the policy covers

For a given plugin id, the highest source in this order that mentions it decides the value.